**Holding more than one CVP access level**

An organization that holds both Defense Access and Red Team Access from Anthropic has to satisfy the security rules for each of them, because compliance is owed per access level. Meeting the rules once is not enough: they must also be maintained. They cover the approved people who use the access (Approved Users) as well as the workspaces where access was granted (Granted Workspaces). These obligations are named the Cyber Verification Program Security Requirements.